**Writing up our Claude API latency search: our cheaper result has two full eval passes, and several also-rans have one each. How should I flag these?**

Use two different labels. Mark the cheaper result "provisional", the word for a result with fewer than the three full passes that each result should have. Mark the also-rans "indicative": configurations other than the results and the baseline are allowed to stay at a single pass, provided they carry that label. A full pass here means running configurations interleaved over the whole eval, less any set-aside tasks, with the baseline among them. The hand-over also states the number of full passes for each result, its ties and the baseline.